**`retrieve`, `update` and `remove` on `client.organization().workspaces().members()`**

Three methods of `client.organization().workspaces().members()` in the Anthropic Rust SDK act on one workspace member, at `/v1/organizations/workspaces/{workspace_id}/members/{user_id}`. Each method uses a different HTTP verb on that path. `retrieve(MemberRetrieveParams)` sends `GET` and `update(MemberUpdateParams)` sends `POST`, and awaiting either returns a `WorkspaceMember`. `remove(MemberRemoveParams)` sends `DELETE` and returns a different type, `MemberRemoveResponse`.

```rust
// params: MemberUpdateParams; awaiting returns WorkspaceMember
client.organization().workspaces().members().update(params).await
```